**A host missing from one command's list**

Claude Code's sandbox network proxy sometimes explains a refusal with the text `not in this command's allowed_domains`. The message concerns the hosts, meaning websites or servers, attached to that particular sandboxed command. In the auto permission mode, the remedy is a rerun: tell Claude to execute the command again and to supply the refused host in its `allowed_domains` parameter.